**Carrying information from one conversation to the next**

An application built on the Claude API may need Claude to pick up facts saved in an earlier session, for example notes on a project that spans several conversations. That calls for files that outlast a session and that Claude itself can write, read, revise and remove. The feature that provides this is the memory tool, a client-side tool based on a directory of memory files.